A spreadsheet-cleanup service used to call the Messages API, where its model got guidance from a second model through the `advisor_20260301` server tool. The team is moving to Claude Managed Agents (beta). Their old code limits how often guidance is requested, and it looks for `advisor_tool_result` blocks, which no longer show up.

Managed Agents offers an advisor too, a model that the primary thread consults mid-turn, but configuration and delivery both differ. The `advisor` member of the agent's `multiagent` block has no `max_uses`, `max_tokens` or `caching` fields, so those settings have nothing to map to and should be dropped. What remains is:

```json
"advisor": {"type": "enabled", "model": "claude-opus-5-6"}
```

Advice arrives through thread events in place of result blocks. The team replaces its block parsing with a handler for `agent.thread_message_received` events whose `from_agent_name` is `anthropic.advisor`.